**I want Claude's tasks to install npm and pip packages without opening the whole internet. Is there a shortcut, and is it download-only?**

There is a shortcut, but it is not download-only. In Claude Desktop on 3P (third-party deployments), add `$packageManagers` to `allowedEgressHosts`, the list of hosts that chats, tasks and Code's sandbox may reach:

```json
{"allowedEgressHosts": [{"host": "$packageManagers"}]}
```

That value covers GitHub and common package sites such as npm and PyPI. Because it includes `github.com`, a command that can reach it can also send data there, and it can do so with any account, not just one belonging to your organization.